**I heard Anthropic is putting $100 million into Claude Frontier Academy and wants thousands of trained engineers out of it. Is that accurate?**

Yes. Claude Frontier Academy, Anthropic's nomination-based program for building hands-on skills with Claude, has a $100M initial investment, and it starts with the Frontier Deployed Engineer (FDE) Residency. Anthropic's stated target is 10,000 Frontier Deployed Engineers by the end of 2027. That figure is a goal and not a count of people already trained; Anthropic expects to award the first Claude Frontier Deployed Engineer badges in early 2027. The Residency is also only the opening program, since Anthropic says additional programs are to be announced in 2027.